Amara wants to give her newsroom colleagues a research tool as one file that they can run directly. The tool is built on the TypeScript Agent SDK and works in development, but after `bun build --compile` it stops with `Native CLI binary for <platform>-<arch> not found`.

The SDK can't resolve its bundled Claude Code binary at runtime, because `require.resolve` doesn't work inside `$bunfs`, the compiled executable's virtual filesystem. The workaround has three parts: embed the platform binary as a file asset, extract it to a real path at startup with `extractFromBunfs()`, and pass that path to the `pathToClaudeCodeExecutable` option. For macOS on Apple Silicon:

```typescript
import binPath from "@anthropic-ai/claude-agent-sdk-darwin-arm64/claude" with { type: "file" };
import { extractFromBunfs } from "@anthropic-ai/claude-agent-sdk/extract";

const cliPath = extractFromBunfs(binPath);
```

Amara then calls `query()` with `options: { pathToClaudeCodeExecutable: cliPath }`, and the SDK launches the extracted binary.